Priyanka manages a translation product and has to approve her engineers' request to change models next week. Her company's API account with Anthropic has zero data retention (ZDR), and she asks whether anything needs confirming before she signs off.

One thing does. The model her engineers want is Claude Opus 5.6, and Anthropic's changelog entry of Dec 21, 2026 says: "If you have zero data retention (ZDR), check whether you're eligible to keep it before switching." The reason is that Claude Opus 5.6 requires data retention by default. On the Claude API, a ZDR customer who isn't eligible to use ZDR with this model receives errors until retention is turned on. Priyanka should therefore find out whether her company is eligible first, and approve the switch once she knows the answer.